The MCP servers field of the Claude Console agent builder is where remote MCP servers are connected to a Claude Managed Agents agent. Each remote server is added by entering its URL. The same field covers authentication: the developer can authenticate the agent so that it takes action on the developer's behalf. Both Managed Agents and the Console builder are in beta.